`pyvar-operational-risk` is the skill included in the Pyvar Operational Risk plugin on the Claude marketplace. The listing names several of the areas that its 44 operational-risk functions address: Basel SMA capital, the loss distribution approach (given as LDA/AMA) together with OpVaR, RCSA scoring, KRI breach detection, scenario analysis and BEICF. These named areas are not the complete list. The skill runs the functions on the live pyvar.com API.